**I'm thinking of trying the Claude desktop beta on my Ubuntu box. What's in it, and what will I be missing?**

Most features are there. Claude Desktop for Linux, which is in beta, has Claude Code, Claude Cowork, and Chat all available at launch. Two features are absent. Computer Use is not yet available on Linux, and Anthropic says it is coming soon. Dictation is also not available in this release. Your plan still determines what you can open: Chat is available on all plans, including Free, while Claude Code and Claude Cowork are available on Pro, Max, Ultra, Team, and Enterprise.